# Memo: what our Claude Tag block entry does and doesn't guarantee

**To:** IT leadership
**Subject:** The block on `files.example.com`

We added a block entry for `files.example.com` to a Bundle attached to our Slack workspace, using the Claude Tag API (beta, Claude Enterprise organizations only). A Bundle is a set of domain entries and credentials that Agent Proxy checks for the requests passing through it. Our channels run in environments that Anthropic hosts.

**What holds.** When the workspace level decides a request, the block wins. An allow entry or credential at that same level can't override it.

**What can override it.** Channel Bundles are checked before workspace Bundles. If one of them allows the host, that channel reaches it despite our block.

**What the API can't confirm.** The API can't read a channel's own Bundle, so someone has to open each one in claude.ai. Read-only entries can also carry a priority that the API doesn't show. Before calling the host blocked, we need to review each Bundle's allow entries (including `*` and `*.example.com`), each Bundle's credentials, and each channel's environment.

**What the block never touches.** Pages that Claude opens with its fetch tool, plain HTTP requests and some package installs follow the environment's network access setting instead of domain entries. Shutting the fetch tool and plain HTTP out of this host requires an environment that doesn't allow it. Web search is executed on Anthropic's servers, so no domain entry and no network setting allows or blocks it.

**Request.** Approve a review of channel Bundles in claude.ai, and approve moving the affected channels to an environment that doesn't allow the host.